**Am I right that Anthropic's bottleneck exercise measures Deploy as three separate numbers rather than one?**

Yes. "The path to an AI-native SDLC: where and how to start" (December 17, 2026) splits Deploy three ways. CI is measured from CI triggered to final result, including queue time and reruns, using CI history. Review runs from PR ready for review to required approvals complete, taken from PR history. Release spans PR merged to live in production, using PR history and deployment logs. The Maintain stage is a single measurement: problem detected to fix live in production, based on the incident tracker and deployment logs.